**Worked example: reading a class written to the anthropic-sdk-python style notes**

The CLAUDE.md file of the anthropic-sdk-python repository gives this class as an example. Several of the file's rules bear on it.

```python
class RetryConfig(BaseModel):
    max_retries: int = DEFAULT_MAX_RETRIES
    """How many times a failed request is retried."""

    timeout: float | None = None

    retry_on: tuple[type[Exception], ...] = TRANSIENT_ERRORS
    """Errors worth retrying. Anything else is raised on the first failure."""
```

*Spacing.* An attribute docstring is the `"""` string placed directly under an attribute. Because at least one attribute here has one, a blank line goes between every attribute, including `timeout`, which is undocumented. With no attribute docstrings at all, the same class would be packed:

```python
class RetryConfig(BaseModel):
    max_retries: int = DEFAULT_MAX_RETRIES
    timeout: float | None = None
    retry_on: tuple[type[Exception], ...] = TRANSIENT_ERRORS
```

*Which attributes are documented.* A short docstring belongs under any attribute whose use isn't obvious, and the guide names a lock and a completion flag as such cases. Docstrings are written in plain, complete sentences. Constructor arguments are described in the `__init__` docstring so that IDEs show them, even when this repeats the class docstring.

*Constants and names.* The default for `max_retries` is `DEFAULT_MAX_RETRIES`. The guide's rule is that a default shown in a signature or docstring refers to the named constant and does not copy its value. `TRANSIENT_ERRORS` follows the rule of naming by meaning, where `RETRYABLE_EXCEPTION_TUPLE` would have named the construction.

*Markup.* Docstring text is Markdown and not reStructuredText, so that it matches the generated docstrings, which come from the Markdown descriptions in the OpenAPI spec. An identifier or literal is wrapped in single backticks, an example sits in a fenced code block, a link takes the form `[text](url)`, and arguments are listed under an `Args:` heading.